# How to Connect the Claude Code CLI to Microsoft Foundry with an API Key

Connecting the Claude Code CLI to Microsoft Foundry takes a provisioned resource with Claude deployments, Azure credentials, and environment variables that enable the integration. This guide assumes that the resource and its deployments exist and covers the last two parts, with an API key as the credential.

**Step 1: Copy the key.** Open your resource in the Microsoft Foundry portal, go to the **Endpoints and keys** section, and copy **API Key**.

**Step 2: Put the key in the environment.** Replace `your-azure-api-key` with the value that you copied. In Bash or Zsh:

```bash
export ANTHROPIC_FOUNDRY_API_KEY=your-azure-api-key
```

In PowerShell:

```powershell
$env:ANTHROPIC_FOUNDRY_API_KEY = "your-azure-api-key"
```

**Step 3: Enable Foundry and identify the resource.** `CLAUDE_CODE_USE_FOUNDRY` switches the integration on, and `ANTHROPIC_FOUNDRY_RESOURCE` names your Azure resource. For a resource called `my-resource`, the Bash or Zsh commands are:

```bash
export CLAUDE_CODE_USE_FOUNDRY=1
export ANTHROPIC_FOUNDRY_RESOURCE=my-resource
```

The PowerShell equivalent is:

```powershell
$env:CLAUDE_CODE_USE_FOUNDRY = "1"
$env:ANTHROPIC_FOUNDRY_RESOURCE = "my-resource"
```

If you would rather give the whole address, set the base URL in place of the resource name:

```bash
export ANTHROPIC_FOUNDRY_BASE_URL=https://my-resource.services.ai.azure.com/anthropic
```

**Keep the two variables straight.** `ANTHROPIC_FOUNDRY_RESOURCE` accepts only the bare resource name. A URL or a host name in that variable is refused by Claude Code at the moment you send a message. The full URL belongs in `ANTHROPIC_FOUNDRY_BASE_URL`.